Having read about three-way data splits, a developer improving a Claude podcast-notes writer plans training, validation and test groups for her 60 eval cases.

The `/claude-api hillclimb` workflow ties the split to how many cases exist: pick the lightest structure that still yields a trustworthy held-out score, meaning a score from cases never read by the analyzer that proposes changes.

- **Default:** train and test. The analyzer reads train, while test picks the winning round and is the headline.
- **Small set, or a cross-case metric such as ranking:** no split. Score everything, use repeated runs to tighten noise, and label scores directional.
- **Large set (about 150+ cases):** optionally add a validation slice to pick the winner and hold test until the end. This is rarely worth the bookkeeping.

Her 60 cases suit train/test. For a binary pass rate, the 95% confidence half-width is roughly `1/sqrt(n·reps)`.